**I expected the Shippo connector to expose a separate tool for rates, labels, tracking and so on. Is that how it's laid out?**

It isn't. The Shippo connector for Claude provides four tools, and none of them is named after an individual shipping task:

- `shippo_list_tools`
- `shippo_describe_tool`
- `shippo_read_execute_tool`
- `shippo_write_execute_tool`

The connector still covers a long list of jobs, including rate comparison, label purchases and refunds, address validation, tracking, customs, pickups, manifests, and batch shipments. Among the four tools, read and write are kept apart, so actions that change state can require approval.